**JSON Schema: origin and role in Claude tool use**

JSON Schema is a standard way to validate data, and it has been around for years. It was not invented for AI tools. In tool use with Claude on Amazon Bedrock, developers apply this existing standard to a particular job: describing the arguments of a tool function, so that Claude knows what the function expects to receive.